After signing in with the `ant` CLI for Claude Platform, a developer may notice a new one-line file in the Anthropic configuration directory. Running `ant auth login` produces it under either of two conditions: the login names a profile, or no such file was present before. The command `ant profile activate <name>` is another writer. This file is `active_config`, and it records which profile (named configuration file) counts as active, with `$ANTHROPIC_PROFILE` taking priority over it.